Platform support for the browser and computer toolsets in Anthropic's Python and TypeScript SDKs is at the beta stage everywhere they are offered:

- Claude API
- Amazon Bedrock
- Claude Platform on AWS
- Claude Models on Google Cloud (Anthropic managed)
- Claude Models on Google Cloud (Google managed)
- Microsoft Foundry

On any of these besides the Claude API, create the SDK client for that platform in place of the Claude API client.